The emotional effect that writing advice has on users is something the writing platform Lex focuses on, according to its founder, Nathan Baschez. He likened choosing an AI model to casting the right actor. Qualitative gains in user experience were therefore among Lex's reasons for the choice, and Anthropic's case study records Baschez saying that the "voice" matching the brand and experience Lex wanted was Claude's.